The costly part of handling input on Claude Platform is prefill, the step in which Claude turns a prompt into an internal working state before producing any response. Repeating that work is avoidable when a request opens with the same prefix as an earlier one: the stored key–value (KV) cache can be read back rather than computed again, at a fraction of the full input price. Anthropic's name for the feature that stores and reuses this state is prompt caching.